Luis fixed three problems that Claude had flagged on his pull request and pushed the commits, yet no new feedback appeared. A colleague in another repository sees fresh comments whenever she pushes, and her fixed threads resolve on their own.

The difference is each repository's **Review runs** setting in Claude Code Review. Luis's repository uses **Once after PR creation**, where a review runs when a pull request is opened, reopened, or marked ready for review. His colleague's repository uses **After every push**, where a review runs on pushes to the pull request branch, catching new issues as the pull request evolves and auto-resolving threads when flagged issues are fixed.

To get the second behavior for the whole repository, Luis asks an Owner or Claude Ship admin to change the setting. Running reviews more often raises spend, and automatic reviews skip drafts and pull requests from forks under either option.